**A file-by-file tour of the claude-agent-sdk-python repository**

Anthropic's GitHub repository anthropics/claude-agent-sdk-python contains the Claude Agent SDK for Python. Its CLAUDE.md describes the role of the following files.

**Main package, `src/claude_agent_sdk/`**

- `client.py` contains ClaudeSDKClient, which is used for interactive sessions.
- `query.py` contains the query function for one-shot use.
- `types.py` contains the package's type definitions.

**Internal code, `src/claude_agent_sdk/_internal/`**

This directory is for internal implementation details.

- `transport/subprocess_cli.py` is responsible for CLI subprocess management.
- `message_parser.py` holds the logic that parses messages.

**Release files**

- `build-and-publish.yml` defines the `publish` and `release` jobs, which hold the PyPI upload rights and the deploy key and do not call Claude.
- `generate-changelog.yml` is where Claude writes the changelog. The job runs after the upload to PyPI and has none of the publishing credentials.
- `CHANGELOG.md` is the only thing that the `release` job takes from the changelog job. The changelog job and the `release` job each refuse it unless it is a plain text file free of credential-like strings, and CLAUDE.md says to keep that arrangement.